Two kinds of trouble can stop a Claude Messages API request in a workspace protected by a customer-managed encryption key (CMEK). Your key management service (KMS) may refuse Anthropic, or Anthropic may be unable to reach the KMS. The error name tells them apart. A refusal shows up as `cmek_key_disabled` or `cmek_key_network_blocked`, while a KMS that Anthropic can't reach produces `cmek_key_unreachable`.